Suppose an OAuth app for Linked billing lacks an operator service account or a default workspace, or the workspace has been archived. These are the usual reasons that trading the customer's authorization code for tokens at `https://auth.claude.com/v1/oauth/token` fails with `unauthorized_client`. On seeing that code in the Claude Platform OAuth beta, check those app settings first: the service account, the default workspace, and whether the workspace is archived.